**`injection_location`: recommended value**

`injection_location` is a setting on a vault environment variable credential in Claude Managed Agents (beta). It controls whether the real secret replaces the sandbox's placeholder in request headers, in request bodies, or in both. The recommended value is:

```json
{"header": true, "body": false}
```

Request bodies are often built from content the agent reads, so a key in a body is more exposed. Check first that the service reads its key from a header. A service that expects the key in the body receives the placeholder and rejects the request.